A Claude API audience that resolves in a Microsoft Entra tenant and yields v2.0 tokens needs three things: an app registration, an `api://<APP_ID>` identifier URI with the token version set to 2, and a service principal. Workload Identity Federation for Azure workloads depends on that audience. In the Azure CLI, these come from `az ad app create`, `az ad app update` and `az ad sp create`, run in that order.

```bash
# App registration
APP_ID=$(az ad app create --display-name claude-api-federation --query appId -o tsv)

# Identifier URI and v2.0 tokens
az ad app update --id "$APP_ID" \
  --identifier-uris "api://$APP_ID" \
  --set api.requestedAccessTokenVersion=2

# Service principal
az ad sp create --id "$APP_ID"
```